**A missed bug is a quality issue**

Suppose a scan overlooks a real vulnerability in the codebase that it was run on. That outcome counts as a quality issue, not a plugin vulnerability, because the scanning is designed to be best-effort. For this reason, findings about the user's own code fall outside the scope of security reports under the security policy of the Claude Security plugin for Claude Code.